Rosa manages operations for a company whose crews travel to customer sites all week. Her day is split between checking who is scheduled where, reading what the crews wrote up after each visit, and chasing hours, receipts and bills. The company already keeps all of this in Techpool, and she wonders whether she can work with those records from inside Claude.

The Claude marketplace lists a plugin for this, named Techpool. It brings Techpool field service operations into Claude and covers seven areas: missions, schedules, field work reports, timesheets, expenses, invoices and clients. Those match the scheduling, reporting and billing work on Rosa's desk. The link between Claude and the Techpool records is the Techpool MCP connector, which comes with the plugin. To get it, the listing page at claude.com/marketplace/plugins/techpool has an "Add to Claude" button.